# Exercise set: images and preserved thinking on the Claude API

Preserved thinking checks each `thinking` block against the conversation as the client sent it, so removing an earlier image on the client is an edit. It applies to Claude Fable 5.2 and 5.1, Claude Mythos 5.2 and 5.1, Opus 5.5+, Sonnet 5.5+ and Claude Haiku 5.5.

**1. A plant-identification app receives large photos from users. What should be tried first?**

Downscale each photo at ingestion, before the first request that carries it. Smaller images make it affordable to keep them all, and no other option is free of loss. Returning images in `tool_result` blocks is the second preference, and a client-side cap comes after that, only when unavoidable.

**2. A browsing agent takes screenshots with a tool. Where should a screenshot go?**

It belongs in the `tool_result` of the screenshot tool. Server-side context editing can later clear old tool results without any client edit. An image in a plain user turn has no server-side pruning path.

**3. The plant app must still limit user-turn images. A draft removes the oldest image whenever the count passes the cap. What is wrong?**

At the cap, every new image forces another strip, and each strip is an edit that costs the reasoning after it. Strip down to the cap minus a headroom, so that a crossing occurs once every N images. Compute what is stripped as a deterministic function of the append-only history. Crossings become rare but still cost reasoning.

**4. Would moving the photos to the Files API remove the need for the cap?**

No. A `file_id` reference keeps bytes stable where a re-fetched URL or re-encoded upload would drift, but it leaves an image's token cost unchanged.